A print shop's order system reaches Claude through a generic HTTP client, since its maintainer chose not to add another library. After a recent change, questions that trigger a paper stock lookup stopped finishing properly.

Reading the raw JSON bodies of a Claude Messages API tool loop is useful in two situations: calling the API without an SDK, and debugging what your own code sends. The print shop is in both.

The maintainer can capture both requests and both responses for one question, then check them in order. The first response should have `stop_reason` set to `tool_use`. The second request should repeat the first, add an `assistant` message with the first response's `content`, including any `thinking` block, and add a `user` message with a `tool_result` whose `tool_use_id` equals the call's `id`. The loop ends when a response shows `end_turn`.